Someone who has signed in with the CLI has already met one setup requirement, because that sign-in is a credential that the SDK can find. Two more items remain: the SDK at its latest version and an agent environment. Together, these three things are what it takes to start building a client for async tools, the Claude Managed Agents (beta) feature for running a custom tool in the background while the conversation with the agent goes on.